**Q: EvolutionaryScale builds its own AI for biology, but it also relies on Anthropic's models in that work, correct?**

Correct. EvolutionaryScale describes itself as building "next-generation AI systems to model the living world," and it also credits Anthropic's frontier models with speeding up its work. Specifically, the company says those models accelerate its ability to reason about complex biological data and to translate that data into scientific insight. It says this helps it push the boundaries of what is possible in life science discovery. EvolutionaryScale's statement is one of the customer quotes on Anthropic's Claude for Life Science Teams page.